**`REPORT_PROMPT` in the vulnerability detection agent**

`REPORT_PROMPT` is the prompt for the report step of the Claude Cookbook vulnerability detection agent (Python Claude Agent SDK, April 22, 2026). It serializes the schema dictionary `REPORT_SCHEMA` with `json.dumps`, adds the triaged findings, and asks for strict JSON only. The schema reaches the model solely as prompt text, so production code should validate the reply with `jsonschema` and retry on failure.

```python
REPORT_PROMPT = f"""\
Convert the triaged findings below into strict JSON conforming to this schema.
Every field is required; use null for not-applicable. Respond with JSON only,
no surrounding prose or code fences.
## Schema
{json.dumps(REPORT_SCHEMA, indent=2)}
## Triaged findings
{triaged_text}
"""
```